To limit an allow or block rule in a Claude Tag Bundle to certain URL paths, an administrator writes regular expressions in RE2 syntax. Two details shape how they are written: the comparison uses the decoded form of the path, and the query string is not part of what gets compared. These expressions go in the `path_patterns` list inside the `match` object of a domain entry. The field comes from the beta Claude Tag API, which only Claude Enterprise organizations can use.